**Q: My Terraform state for a Claude Tag Slack channel has a value beginning with `slws_`. That's a workspace identifier, correct?**

Correct. The Anthropic Terraform provider's `anthropic_beta_claude_tag_slack_channel` resource, which represents a Slack channel set up for Claude Tag, has a `slack_workspace` block under `sources.guest_policy`, `sources.instructions` and `sources.model`. Each of those blocks contains `slack_workspace_id`, a read-only string that holds the workspace's identifier and starts with `slws_`. A full path looks like `sources.instructions.slack_workspace.slack_workspace_id`. Slack's own identifier for a workspace is a different value: it starts with `T` and appears in this resource as `workspace_id`.